**Q: I'm not a lawyer, just a creator whose work got pulled. What happens if I use the counter mode of Anthropic's ip-legal takedown skill?**

For a non-lawyer, the claude-for-legal skill tells Claude to ask whether you have reviewed the DMCA counter-notice with a licensed attorney, solicitor, barrister or other authorised legal professional in your jurisdiction. Claude states that this step needs licensed professional judgment rather than its own review, and it generates a one-page brief for that conversation. It also offers referral resources: your professional regulator's referral service (state bar in the US, SRA/Bar Standards Board in England & Wales, Law Society in Scotland/NI/Ireland/Canada/Australia, or your jurisdiction's equivalent), law school IP clinics, and the ABA IP section (US).